**We already run Lorikeet, and I'm looking at its plugin for Claude. Which of the plugin's tools deal with workflows?**

Four of the tools named in the Lorikeet plugin's listing in the Claude marketplace concern workflows:

- `list_workflows`
- `get_workflow`
- `get_workflow_context`
- `get_natural_language_workflow_guidelines`

One name starts with `list_` and the other three start with `get_`. They appear together near the top of the plugin's tool list, directly after `whoami` and `get_brand`. Lorikeet describes itself as a platform whose AI agents work across voice, chat and email for complex and regulated businesses, and the plugin can be added to Claude from its listing on claude.com.